Reusing a prior part's CAD model must leave that model untouched: it is not saved, not edited in place, and not the active document while anything is written. Claude for Manufacturing gets there by ordering the steps so that the copy comes first, the active document's name is checked ahead of the first write, and new parameter values go only into the copy. The repository notes that this has not been run through the connector. `design-space-explore` and `rfq-to-quote` path B share the procedure, which is called "open, apply, save as new".